YUV420 (I420) planar is the format required for raw video sent through the Zoom Video SDK on Windows, according to the Send Raw Video example in the Zoom plugin from Anthropic's knowledge-work-plugins repository. The color space must be YUV, not RGB. The example's requirements table gives five supported resolutions, 90p, 180p, 360p, 720p and 1080p, and a frame rate of up to 30 fps.